Months after a conference, a hobbyist named Yuki opens a workshop folder at home. She needs to launch the interface, and she has since upgraded her Python packages, which may matter.

The CLAUDE.md of "Ship Your First Managed Agent", the Claude Managed Agents workshop in anthropics/cwc-workshops, lists the practical details. The dashboard starts with:

```
streamlit run app.py
```

Its chat panel shows which of the four parts are on. The log is mounted in the agent's container at `/mnt/session/uploads/app.log`.

As for packages, the workshop was tested with `anthropic==0.116.0`. The stub comments in `agent.py` give exact call shapes, and a newer SDK may disagree with one of them. In that case Claude Code is told to say so instead of guessing. Yuki can compare her installed version with 0.116.0, bearing in mind that the workshop is a sample that is not maintained.